A falling error rate is good news, and so is a drop in cost or latency. An eval report that presents those drops as if higher values were preferable gives its reader a reversed first impression. For reports built with the claude-api skill's full eval viewer, two elements need checking so that lower-is-better metrics read as such: the Summary chart and the colour scale.